An accelerator mentor is preparing a session for alumni whose companies launched successfully and are now growing fast. She needs a short agenda of what tends to get hard next. Anthropic's Founder's Playbook, its guide to building an AI-native startup, names four challenges for the Scale stage. The first is delegating the operational layer, so that systems run reliably without being babysat. The second is scaling technical operations, because customers want a dependable infrastructure partner and not only a product. The third is scaling organizational functions such as hiring, payroll, accounting and legal operations. The fourth is building a go-to-market (GTM) function, since organic growth has a ceiling that most founders hit before they have ever had to build one. Those four headings give the mentor her agenda.